**Q: I run a long chat on the Claude Agent SDK with streaming input, feeding messages into one live session. After hitting the turn limit the next message worked fine, but since hitting the spend limit every message fails. Shouldn't both reset?**

Only the turn count resets. With streaming input, the session stays alive past a cap result, and the count for `maxTurns` / `max_turns` starts over.

The budget works differently. The total tracked against `maxBudgetUsd` / `max_budget_usd` accumulates across messages. Once spend reaches the cap, later messages in the same conversation end with the same budget result, subtype `error_max_budget_usd`. A `/clear` starts the budget over.

In TypeScript, also wrap the loop in a try block, since it throws when the last response ends in an error result.